**Checking before I run it on an M&A model: the audit-xls skill does look at whether accretion/dilution uses the right share count, yes?**

Yes, that is the first merger-model bug on its list. The audit-xls skill in Anthropic's anthropics/financial-services repository (earnings-reviewer plugin) has Claude look for accretion/dilution built on the wrong share count, pre-deal versus post-deal. The check belongs to model scope, the audit of the entire workbook. Four other merger bugs accompany it: synergies that are not phased in, a purchase price allocation that doesn't balance, foregone interest on cash that is not included, and transaction fees that are missing from sources & uses.